**Q: I found a history edit in our harness that breaks Claude's earlier reasoning, and there's no way to rewrite it as an append. What code do I write?**

Very little, because the fix here is a decision. On Claude API models with preserved thinking, such as Claude Fable 5.1 or Claude Mythos 5.1, editing earlier content invalidates the thinking blocks that follow it. When an edit has no append-only form, take four steps:

1. Measure what keeping the edit costs.
2. Choose `"error"` or `"drop_block"` for `prefix_mismatch_behavior` in production.
3. Set that value explicitly.
4. Record the cause as "measured and decided", along with the setting and its cost.

The written record keeps the next engineer from reopening the question. Note that `"error"` stays out of production while a measured-but-unfixed cause remains.